Inheritance in Claude Tag works between scopes, where a scope is a Slack channel, a workspace, or the whole organization. A scope that has no setting of its own takes the value from its parent. When a channel does have its own setting, it overrides the workspace's. As a result, two channels can run with different connectors, models, and instructions.